Two clusters each rely on a different certificate authority (CA) for the same Claude Enterprise MCP tunnel, and both CAs are listed unrevoked. The tunnel is full, and the remedy is to remove one install; the same holds for two first hosts. An earlier case takes priority: a half-finished replacement where setup didn't stop at the limit simply continues with the recorded old fingerprint, without making room. When neither case matches, revoke an unused certificate. All of this follows from the limit of two CAs, which also counts expired entries under **Certificates**.